A school administrator built a skill for making class timetables and tested it with "make a class timetable" and similar prompts. Every one passed, both before and after she rewrote the skill's summary, so she learned nothing about which version was better.

Her prompts were too direct to separate the two. When testing Agent Skills, the most useful should-trigger queries (prompts for which the skill ought to load) are those where the skill would help although the link isn't obvious from the query itself. A prompt that asks for exactly what the skill does would trigger any reasonable `description`, and the wording only shows its effect on the indirect cases. She could try something like "three teachers share one lab and keep clashing on Tuesdays, can you sort it out?" and see which description leads the agent to load the skill.